Code that branches on why a cron-scheduled deployment in Claude Managed Agents (beta) failed to create a session should not stop at rate limits and resource problems. The Python SDK loop below sets aside the rate-limit error and the four resource errors, then prints whatever remains. One more type that a failed deployment run can carry, and that lands in this remainder, is `unknown_error`.

```python
handled = {
    "session_rate_limited_error",
    "environment_archived_error",
    "agent_archived_error",
    "vault_not_found_error",
    "vault_archived_error",
}
for run in client.beta.deployment_runs.list(deployment_id=deployment.id, has_error=True):
    if run.error.type not in handled:
        print(run.created_at, run.error.type, run.error.message)
```